After giving his release-notes skill a low reasoning level, Viktor wonders how far that reaches in Claude Code. Does it end with the skill's own steps, or affect the follow-up work he asked for in the same message?

The `effort` frontmatter field sets the effort level, which controls how much Claude reasons, and its duration depends on what carries it. A skill's `effort` applies until the end of the turn the skill runs in, so the rest of Viktor's turn uses it too. With `context: fork`, it applies for the forked subagent's run:

```yaml
effort: low
context: fork
```

A subagent's own `effort` applies while that subagent runs, unless its invocation overrides it. If `CLAUDE_CODE_EFFORT_LEVEL` is set, that level applies instead, and a `maxEffortLevel` or organization effort cap still limits the level.